Crossword solvers wait several seconds for a hint, so the puzzle app's developer finds a tweak to his Claude API calls that should cut the wait without raising the monthly bill. In the team chat he starts typing, "Costs nothing, so there's no risk."

The second half of that sentence doesn't follow from the first. In Claude API latency work, "adds no cost" describes dollars only, and a change that leaves the bill alone can still alter what the model answers. A hint might come back faster and give away the whole word. Before any check, the strongest honest description is "least likely to change the answers", together with what would check it. Here the check is the app's eval, its quality test for hints, run on the current and changed setups in the same run. If the app has no eval, his timings are labeled "quality not checked".